**My phone keeps capitalizing my replies, like "Yes abcde". Will that break permission approvals through my Claude Code channel?**

Not if the channel's inbound handler accounts for it. The verdict regex carries the `/i` flag so that autocorrect capitalization still matches:

```ts
const PERMISSION_REPLY_RE = /^\s*(y|yes|n|no)\s+([a-km-z]{5})\s*$/i
```

Matching is only half of the job. Claude Code issues request IDs in lowercase, so normalize the captured ID before you send the verdict back:

```ts
const m = PERMISSION_REPLY_RE.exec(message.text)
// in the verdict params:
request_id: m[2].toLowerCase(),
```

With both in place, a reply such as `Yes Abcde` becomes a verdict for `abcde`. Claude Code channels and their permission relay are in research preview.